**`ant messages create`: streaming option?**

Add `--stream`. The `ant` CLI creates Claude Messages API requests from the command line, and this flag makes the response arrive incrementally over server-sent events (SSE) instead of as one complete message. Here is a streamed request to Claude Opus 5.6:

```bash
ant messages create --stream \
  --model claude-opus-5-6 \
  --max-tokens 1024 \
  --message '{role: user, content: "Hello"}'
```

The remaining flags are the ones a non-streaming call uses: `--model` takes the model ID, `--max-tokens` sets the output limit, and `--message` supplies the user turn. No separate streaming subcommand is involved; it is the same `ant messages create` command with one more flag.